`/claude-api migrate`, the subcommand of the `claude-api` Agent Skill that updates code for a newer Claude model, explains its work as it edits, stating what it changes and why. At the end it produces a checklist of things for the developer to verify personally. The list typically includes integration tests, prompts that control length, and new baselines for cost and rate limits.